The container of a Claude Managed Agents session can stay entirely free of an API key if the work is split in two. The agent only asks for a call, and the process that reads the session's SSE stream, called the orchestrator, performs it with credentials held on the host. What the agent template contains, in TypeScript, is a credential-free declaration:

```ts
tools: [{ type: 'custom', name: 'linear_graphql', input_schema: { /* query, vars */ } }]
```

The orchestrator acts on a request when it arrives as an allowed `agent.custom_tool_use` event.